# Retrospective: the recommendation nobody could reproduce

*An illustrative blameless review of an eval hill-climb on a Claude-powered meeting summarizer.*

**What happened.** The team was improving the summarizer in rounds, scoring each variant against a fixed eval. Variants `v2` and `v3` tied on the primary score. An engineer then wrote a throwaway script that counted missed action items, saw that `v2` did better, and recommended it in chat. A week later a reviewer opened `.claude/hillclimb/<flow>/` and found no trace of that number.

**Why it was a problem.** On the recorded evidence the two rounds were tied, and a tie favors the later round, so the files pointed to `v3`. The only support for `v2` lived in a scratch script, which is not allowed to decide a winner. The flow directory has to let a reader verify every figure behind a recommendation from `report.html`, `narrative.md` and the `vN/` files, with no access to the conversation.

**What should have happened.** The moment the new metric changed the pick, the engineer needed to pause and fold it in:

1. Add the action-item metric to the runner's grader, so that each row carries it.
2. Declare it under `metrics` in `_state.json`.
3. Re-grade the existing variants in place, putting earlier and later ones on equal terms.
4. Rebuild the report and the status table.
5. Recommend only after those steps.

**A related gap.** The engineer had also described inter-rep consistency in prose. That measure is computed across cases and has no per-row value, so its place is a per-variant comparison table in `metrics.md`, which the full viewer renders.